**Q: We run Claude Desktop on 3P and want everyone to get the same MCP servers. Can I copy over the `managedMcpServers` entries we wrote for Claude Code?**

Don't copy them as they are, because Claude Code's same-named setting takes different fields. Desktop's `managedMcpServers` key pushes MCP servers to all users of Claude Desktop on 3P. In each entry, set a transport of `"http"`, `"sse"`, or `"stdio"`, add the connection details, and optionally include a `toolPolicy` map to restrict that server's tools.

Deliver the key through Desktop's device management policy or through the `desktop` block of a Claude apps gateway policy. For gateway delivery, run Claude Code v2.1.232 or later on the gateway server.